`addTool()` does more than register a tool class on the Anthropic Java SDK's beta `MessageCreateParams` builder. By default, it also runs a local check on the JSON schema that the SDK derives from the class. Anything the check doesn't allow, such as `minimum` or a `Map` field, causes an `IllegalArgumentException`. The tool below triggers one.

```java
import com.anthropic.models.beta.messages.MessageCreateParams;
import java.util.Map;

static class SetLabels {
    public Map<String, String> labels;
}

// Throws IllegalArgumentException because of the Map field
MessageCreateParams.builder().addTool(SetLabels.class);
```